A fresh analyzer drives each round in one example approach to eval hill-climbing, the practice of improving a Claude-powered app against a fixed eval. It reads the train traces, meaning the full transcripts of the cases read while iterating, and proposes one change. That change is applied, the full eval set is rerun, and a status table is posted. The example caps the loop at 8 rounds. These steps illustrate what a plan's approach paragraph can say; the actual number of rounds is the user's call.